An operations agent might need GitHub MCP tools and agent toolset tools judged by the server, with shell commands reserved for manual sign-off. Claude Managed Agents (beta) expresses this with `auto` as each toolset's default and one `always_ask` override on `bash`. Declare a server named `github` in `mcp_servers`, then hand both Python values to `client.beta.agents.create(...)`:

```python
mcp_servers = [
    {"type": "url", "name": "github", "url": "https://mcp.example.com/github"},
]
tools = [
    {
        "type": "agent_toolset_20260401",
        "default_config": {"permission_policy": {"type": "auto"}},
        "configs": [{"name": "bash", "permission_policy": {"type": "always_ask"}}],
    },
    {
        "type": "mcp_toolset",
        "mcp_server_name": "github",
        "default_config": {"permission_policy": {"type": "auto"}},
    },
]
```